A support engineer at a dance-studio booking product gets screenshots from teammates whose workspace saves were rejected, and she wants a quick way to sort them.

The rejections involve an Amazon S3 bucket used as customer-owned storage for Enterprise Frontier Safeguards (EFS), which is in beta. When Anthropic refuses the bucket at save, the Claude Console lists the failed checks in a dialog. For any failed check other than "Another organization's External Storage", the team fixes the cause and saves the workspace again. When the cause isn't clear, the Anthropic account team is the contact.

Some screenshots show no checks. If a bucket was selected under **Safety Case and Transcript storage**, no checks are listed, and the error doesn't mention Human Review, she treats it as a refusal under **Safety Case and Transcript storage**, as she does any error shown under that setting.